"We only imported that channel last week, so dropping it puts things back the way they were, right?" The question comes from a developer at a craft brewery's distribution arm. An admin set up the kegs-logistics Slack channel for Claude long before Terraform was involved.

The answer is no. In Anthropic's Terraform provider, destroying an `anthropic_beta_claude_tag_slack_channel` resource removes the channel from Claude Tag, whose API manages Claude's Slack settings (beta, Claude Enterprise organizations only). It makes no difference who set the channel up. The channel's settings, sessions, memory, and other Claude Tag data are deleted even when Terraform didn't create the setup, and nothing brings them back.

To back out of the import and keep the data, the developer replaces the resource block with this and runs `terraform apply`:

```hcl
removed {
  from = anthropic_beta_claude_tag_slack_channel.kegs

  lifecycle {
    destroy = false
  }
}
```